The newest development on a matter appears first in its history file, placed directly beneath the `---` after the header. Each entry opens with a heading in this form:

```markdown
## [YYYY-MM-DD] — [Event type]: [short title]
```

A paragraph summary follows, then a "Fields changed" list written old → new, which is dropped when nothing changed, and a "Related doc" path when the user supplies one. The file is `~/.claude/plugins/config/claude-for-legal/litigation-legal/matters/[slug]/history.md`, with `[slug]` naming the matter, and the layout is set by the `/matter-update` skill of Anthropic's litigation-legal plugin.